**Typewriter-style chat bubble: what happens to words I've rendered if Claude gets stopped?**

First time streaming from the Claude Messages API! I append each piece of text to the bubble as it comes in. If a safety check halts the reply, do those words get removed somehow?

**Answer:** No, they remain until your code removes them. A safety classifier can stop a response after part of it has streamed, which is called a streaming refusal. Every event you received before that point stays as it was, so the Claude API has no way to pull text off your screen.

Once the stream ends, read the stop reason. If it is `"refusal"`, swap the partial text in the bubble for a message, such as a note that the response was stopped and the user can rephrase.